**Forced tool use, tool changes and inference hooks with async tools**

Forced tool use is supported with async tools in the Claude Messages API wherever the model and the thinking setting allow forcing. A forced choice can pick the wait tool. Mid-conversation tool changes, meaning a tool that is added or withdrawn, are supported too, with rules for the affected tool. Inference hooks have an account condition: they are available only to Claude Enterprise organizations.